Having `/call-prep` pull from Salesforce, or `/variance-analysis` run against Snowflake, without Claude asking which system to use depends on one input in a plugin customize session. Pre-built Claude plugin skills start with generic references such as the CRM or the data warehouse. Telling Claude which tools your team actually uses replaces those references and wires every skill to its proper connector. A tool whose connector hasn't been enabled can still be named, and Claude puts it on a list to connect afterward.